**Q: Writing error handling for plugin uploads. Is the HTTP status all I have to go on?**

There is a more specific signal in the response body. Create Plugin (`POST /v1/organizations/plugins`), part of the Plugins API for Claude Enterprise organizations, puts its endpoint-specific codes at `error.details.error_code`. That value separates failures that share a status: `plugin_name_taken` and `skill_name_taken` both arrive as HTTP 409, and three different codes arrive as HTTP 400. Branch on `error.details.error_code` for those cases. Keep a fallback path too, because this endpoint, like any other method, can return the Claude API's general HTTP errors in addition to its own codes.